A developer who needs to know which identifier to send for Claude Sonnet 5.6, what limits apply to the model, or how much it costs can find all three answers in one place. Anthropic documents the model IDs, limits, and prices for Claude Sonnet 5.6 at https://platform.claude.com/docs/en/models/sonnet-5-6/overview. That address is the model's overview page on Claude Platform, titled "Claude Sonnet 5.6."